**How should a nightly security job list plugins, and how does it notice removals?**

*I'm building an inventory on the Claude Enterprise Plugins API and hoped to fetch only changes, plus some event for deletions.*

Fetch the full list each night. Page through `GET /v1/organizations/plugins?limit=100` until `next_page` is `null`, and read two fields from every plugin on every run: `reach`, which summarizes how far a version reaches on members' machines and beyond, and `content_scan`, its scan result.

Waiting for an event would miss some removals. When a Git synchronization or an account deletion removes a plugin, it vanishes without one. Its absence from the complete list is what shows it is gone.